**How does the eval report know which metric columns to draw? And why is my legend text ending in "…"?**

For a Claude app eval built with `/claude-api build-eval`, the columns come from the `metrics` key in `.claude/hillclimb/<flow>/_state.json`, where `<flow>` is the flow under evaluation. You declare each metric's id and its label there, and the report draws columns to match.

The ellipsis means a `label` is too long. The full report viewer's legend has limited width and truncates text that doesn't fit, so keep each `label` to 14 characters or fewer. A label like "Recall" fits, while "Recall (fraction of positives found)" does not. Qualifiers, units and definitions belong in `metrics.md`.